A closing tag does not prove that the text inside it is complete. One long Claude Haiku 5.5 report on Apple's Q3 FY2023 statements ran through its tables, began a prose recap, and broke off mid-sentence at "The nine-month year", with `</info>` following immediately. That `</info>` tag ends the XML wrapper around the quarter's extracted data. The cut-off passage is the Summary in the sample sub-agent output of the Claude Cookbook recipe "Using Haiku as a sub-agent".